What is the agent's job, what data does it need, and where is the interesting judgment call? An author adding a breakout (a runnable agent scenario) to Anthropic's agent-sdk-workshop repository answers these questions first and records the answers in the breakout's README, leaving `config.py` alone until that is done. The job fits one sentence, for example "Diagnoses production incidents" or "Prepares account briefings before renewal calls." Picturing the screen of a human in that role shows which data belongs. Together these decisions make up the scenario design.